**Q: My understanding is that when Claude helps set up the Slack × Claude Managed Agents quickstart, it isn't meant to add extras until the basic bot works. Is that right?**

Yes. The quickstart's CLAUDE.md, in `managed-agents/slack` of anthropics/claude-quickstarts, tells Claude to offer extensions only after the base bridge works. Even then, Claude is told to ask which ones the user wants, if any. Six are on the list: mounting a GitHub repo into the session container, MCP tools so the agent can act, outcomes (a rubric-graded iterate loop), multiagent (a coordinator with a subagent roster), a memory store for cross-session persistence, and custom tools that execute on the host side.